**Before I start changing passwords: how can I tell why the `database` check failed on my self-hosted Claude Managed Agents server (Docker Compose)?**

Read the server log first, because that failure has more than one possible cause:

```bash
docker compose logs -f cma-server
```

When the readiness check answers `not_ready` and `database` is in the state `failed`, one of two things generally lies behind it. The database may have rejected the server's login, and a wrong password is one example of that. Alternatively, a connection to the database that was already open may have broken. The log is how you tell them apart, so the password is worth revisiting only if it shows a rejected login. Should the log show neither a rejected login nor a broken connection, check that the server can reach the database.